**Replacing one-module-per-name imports in anthropic-sdk-python**

A run of deep imports, one module per name, looks like this:

```python
from ...types.beta.beta_stop_reason import BetaStopReason
```

Such lines can usually be collapsed into a single grouped line, `from ...types.beta import BetaMessage, BetaStopReason`, because nearly all generated models and params are re-exported by `types/` and `types/beta/`. Going deep remains correct when the parent lacks the name (`ParsedBetaMessage` is one) or when a parent import would cause a cycle. This grouping rule is part of CLAUDE.md, the contributor guide of Anthropic's Python SDK repository, anthropics/anthropic-sdk-python.